`Parameters` is the `rmcp` wrapper that unwraps the arguments a client sends to a Model Context Protocol (MCP) tool written in Rust. A tool method destructures it in its signature, so the fields of the request struct become local variables, and the method returns `Result<CallToolResult, ErrorData>`. In the example weather server, `get_alerts` receives `state` from its `MCPAlertRequest` input struct with this signature:

```rust
async fn get_alerts(
    &self,
    Parameters(MCPAlertRequest { state }): Parameters<MCPAlertRequest>,
) -> Result<CallToolResult, ErrorData>
```